**Knowing when EFS storage is ready**

Expect a wait of about half an hour, in the usual case, after saving buckets and keys for Enterprise Frontier Safeguards (EFS, beta) on Claude models on Google Cloud. Anthropic spends that time checking every bucket and key. Storage is ready when all of them show `active`. A failed check names the problem in the response; the platform corrects it and then repeats the save. The Python SDK method for reading the statuses is `retrieve` on the data controls API:

```python
client = anthropic.Anthropic()

print(
    client.beta.organization.providers.google.projects.data_controls.retrieve(
        "123456789012"
    )
)
```